Helen's bot attends a volunteer board's Zoom meetings from a Linux server. One evening the check for unprocessed media access came back negative, the bot did nothing further, and she had no record of the call. She wants a second option for such nights.

The Zoom plugin's Meeting SDK Linux guide, in Anthropic's knowledge-work-plugins repository, calls its answer runtime capability detection. When `CanStartRawRecording()` returns anything other than `SDKERR_SUCCESS`, the bot tries local recording as a fallback. That path has its own check: `StartRecording(time, path)` is called only if `CanStartRecording(true)` returns `SDKERR_SUCCESS`.

```cpp
SDKError canRecord = record_ctrl->CanStartRawRecording();
if (canRecord != SDKERR_SUCCESS) {
    // Fallback: Try local recording
    if (record_ctrl->CanStartRecording(true) == SDKERR_SUCCESS) {
        record_ctrl->StartRecording(time, path);
    }
}
```

The `record_ctrl` variable is the recording controller returned by `meeting_service->GetMeetingRecordingController()`.